Writing ShopifyQL queries previously took technical expertise. In the deployment Anthropic describes in its article on retail AI, a merchant instead asks a question in natural language, and Claude turns it into those queries. The aim is to translate complex requests from merchants into insights they can act on. The AI assistant that does this is Sidekick, which Shopify deployed Claude to power.